**Logging what a Claude Opus 4.8 advisor said**

Advice can be written to a debug log only when the advisor model returns it unencrypted. Claude Opus 4.8 is such an advisor in the Claude API's advisor tool (beta), which lets the request's top-level model consult a second model for planning. Its guidance is found inside the `advisor_tool_result` block, in a `content` object holding the words under `text` and a `stop_reason` beside them. Because other advisors return a different shape, confirm the content's type first. The plaintext type is `advisor_result`.